**Admin API from Rust: how do I get it?**

Enable the `admin` Cargo feature on the `anthropic` crate. A Cargo feature is an optional part of a crate that you switch on by name, and in the Anthropic Rust SDK the Admin API is one of those optional parts:

```bash
cargo add anthropic --features admin
```

With `admin` on, the SDK includes its support for the Admin API. If you installed the crate with a bare `cargo add anthropic` and can't find that support, this feature is the first thing to check. Keep in mind that the Rust SDK is in beta, so minor releases before version 1.0 can include breaking changes.